`agent.tool_use`, `agent.mcp_tool_use` and `agent.custom_tool_use` are Claude Managed Agents events that can leave a session waiting on the client. A call whose `evaluated_permission` is `ask` is resolved by sending `user.tool_confirmation`, and a custom tool's call is resolved by sending `user.custom_tool_result`. If the SSE stream drops while one of these is pending, the session can deadlock: the client disconnects, the session idles, the client reconnects, and no resolution ever arrives. Fetching `GET /v1/sessions/{id}/events` on each reconnect, after opening the stream, guards against this.